**`ActionsManager` in the email-agent demo**

`ActionsManager` is a TypeScript class in `ccsdk/actions-manager.ts`, defined by the Actions Specification (v2) of the email-agent demo in the anthropics/claude-agent-sdk-demos repository. Actions are one-click operations shown in the demo's chat interface. The class loads action templates, stores the action instances that the chat agent creates, executes them and logs each execution. Its state is two in-memory Maps: `templates` goes from a template ID to `{ config, handler }`, and `instances` goes from an instance ID to an `ActionInstance`.

```typescript
private templates: Map<string, {
  config: ActionTemplate;
  handler: Function;
}> = new Map();
private instances: Map<string, ActionInstance> = new Map();
```